The file `skills/prospect-intake/templates/analyst-handoff-template.md` in the GitHub repository anthropics/claude-for-financial-advisors is the analyst handoff template of the prospect-intake skill. That skill belongs to Claude for Financial Advisors, an Anthropic plugin of ready-to-run workflows for Claude Cowork. The template defines an internal document, and its readers are the analyst team building the full proposal for a prospect.